**Q: I excluded my code runner from web fetch's URL sources. Are my other client tools harmless, since they don't execute anything?**

Not necessarily. Any client-side tool can hand back text the model wrote, for instance an error message that quotes its input. The Claude API's web fetch tool treats client-side tool results as an allowed URL source by default, so a URL quoted that way becomes fetchable.

To remove all of them at once, set `client_tool_results` to `"none"` in the `url_sources` parameter:

```json
{
  "type": "web_fetch_20260318",
  "name": "web_fetch",
  "url_sources": {
    "client_tool_results": { "type": "none" }
  }
}
```

User messages and earlier web search or web fetch results still count, because their keys default to `{"type": "all"}`. A URL that appeared only in a client tool result now returns `url_not_in_prior_context`.